Someone who serves customers, keeps the back office running, manages the supply chain, or leads a small company is part of the intended audience of one Claude Academy course. That course looks at ordinary small business tasks through the 4D Framework of Delegation, Description, Discernment, and Diligence, and it examines the question of adopting AI throughout a small business. Anthropic calls it "AI Fluency for small businesses."